**What happens to a credential created after you connect a secret manager**

Someone creates a vault credential, one of the stored credentials that agents use, on a self-hosted Claude Managed Agents server that is connected to a secret manager. The secret itself goes to the secret manager, saved under a name that starts with a string set aside for this server. Only a reference to it lands in the server's database. This behavior applies to each new credential, is turned on by the `secret_store` section of the settings file, and takes the reserved string from that section's `prefix` field.